Control over a deck generated by Claude comes from spelling the deck out. State how many slides there are, give each one its title and any subtitle, list its metrics and bullets, and name the chart, such as a bar chart or a line chart. A short style line like "Clean, data-focused design." ends the request. The Claude Cookbook's financial applications notebook (October 15, 2025) prompts the `pptx` Skill this way, for example:

```text
Slide 3:
- Title: "Quarterly Trend Analysis"
- Line chart showing revenue growth Q1-Q4
```